The record of one change in a Claude Managed Agents memory store on Amazon Bedrock (beta) answers several questions. When it was written is in `created_at`, who wrote it in `created_by`, and what kind of change it was in `operation`. Its location is given by `path`, `memory_id` (`mem_...`) and `memory_store_id` (`memstore_...`). The text and its measurements are in `content`, `content_sha256` and `content_size_bytes`, while `redacted_at` and `redacted_by` cover redaction. This record carries a unique `id` of the form `memver_...` and has `type: "memory_version"`.